Finding out what network access a Claude Managed Agent needs on NVIDIA OpenShell involves three operations in staging. Grow lets a blocked agent propose a rule, approved only if policy plus rule remains provably within the signed ceiling of maximum access. Promote writes what sessions used into a diff of `policy.yaml`, proved within the ceiling. Shrink does the same for what they stopped using, and the result must fit within both the earlier policy and the ceiling. A person reads and merges those diffs. Anthropic's `openshell-policy` quickstart names this phase Discover.